The month-end-prep skill, part of Anthropic's Small Business plugin in the GitHub repository anthropics/knowledge-work-plugins, defines a suspicious duplicate in Step 4 (Detect suspicious duplicates). It tells Claude to flag a transaction only when all three tests are met: the amounts are the same within 0.01 in the business's currency, the vendor or customer name is the same, and the postings fall within 5 calendar days of each other. Claude presents the flagged pairs to the user, who rules on each one. A pair may be legitimate, such as a recurring weekly subscription, or a real duplicate to void.